**Approval and AI disclosure on voice calls from Claude**

User approval and an opening disclosure both apply when a call goes out through one Claude marketplace plugin's connector. The user has to approve the call, and the call begins with a statement that the caller is an AI assistant acting on that user's behalf. In the words of the listing, "Calls through the connector need your approval and open by saying an AI assistant is calling on your behalf". The connector in question is the Vapi connector, included in the Vapi plugin for voice AI agents.